**Memo to a product manager: what happens to an unlinked customer's requests**

You asked whether customers can keep using our Claude feature when we can't bill their Claude organization. We use linked billing, part of the Claude Platform OAuth beta, in which a connection ties the customer's organization to one of our user profiles.

**Does a refusal cost anything?** No. When the Claude API refuses a request before Claude starts a reply, neither side pays.

**Can we simply retry?** Not after a `402` or `403`: the same request is no use while the cause lasts. Only a new connection's first seconds are an exception.

**When is the link itself the problem?** For 403 `user_profile_billing_not_authorized`, once engineering confirms that the request is correct, the connection status for our app answers this:

- `not_connected`: the customer hasn't linked through this app. A link made only through our separate test app doesn't count.
- `disconnected`: the connection ended. `last_revoked_reason.type` gives the reason, and the User profiles page shows the profile as **Unlinked**.

In both states, requests can bill only us until the customer links through this app.

**How would we cover the cost?** We send the request again with `bill_to: "self"` in `billing_policy`, authenticated as our operator service account and not with a customer's access token. Requests that send `billing_policy` need the beta header `user-profiles-billing-2026-10-01`.

**Is there a catch?** An organization that Anthropic has limited to billing customers can't pay for requests itself. If that limit applies to us, this fallback isn't available.